**Pruning spent reminders saves no tokens and risks an error**

Trimming old one-turn reminders from a Claude Messages API history gains nothing, because they already count for no input tokens in usage or in token counts. It can also cause a failure. Where the model has preserved thinking, removing one, altering its clearing point, or refreshing a value in it ("41,000 tokens left" becoming "38,000 tokens left") causes each following thinking block to fail the prefix check, so the request may be rejected with a 400. Resend these cleared turn-scoped system messages (`clear_at: "next_user_message"`, beta header `mid-conversation-system-clear-at-2026-08-21`) exactly as first written.